**Q: QBI deduction and SEP-IRA contributions: are they in the tax-season-organizer estimate, and how much could they matter?**

Neither is included in the estimate from the tax-season-organizer skill in Anthropic's small-business plugin. The skill's calculation-assumptions reference, written for the 2025 tax year, notes that both can matter. It says the QBI (qualified business income) deduction under Section 199A can reduce federal tax by up to 20%. It also says that retirement contributions, such as a SEP-IRA or Solo 401k, can significantly reduce the self-employment (SE) tax base. Both appear on the list of exclusions that the skill tells Claude to include in every output, flagged so that the accountant applies them.